**`Apps.ProjectTagKeys.Values` (Anthropic Go SDK, beta)**

`client.Beta.Organization.Apps.ProjectTagKeys.Values` handles the values of a project tag key. This beta service of the Anthropic Go SDK works against /v1/organizations/apps/project_tag_keys/{project_tag_key_id}/values. `New` sends a POST and returns `*anthropic.BetaProjectTagValue`. `List` sends a GET and returns `*pagination.PageCursor[anthropic.BetaProjectTagValue]`. Each method takes a context, the `projectTagKeyID` string and its own params struct.

```go
client.Beta.Organization.Apps.ProjectTagKeys.Values.New(ctx context.Context, projectTagKeyID string, params anthropic.BetaOrganizationAppProjectTagKeyValueNewParams) (*anthropic.BetaProjectTagValue, error)
client.Beta.Organization.Apps.ProjectTagKeys.Values.List(ctx context.Context, projectTagKeyID string, params anthropic.BetaOrganizationAppProjectTagKeyValueListParams) (*pagination.PageCursor[anthropic.BetaProjectTagValue], error)
```